The SingleStore connector is one of the components included in the SingleStore plugin for Claude Code, the official plugin that SingleStore lists in the Claude plugin marketplace. It connects to `mcp.singlestore.com`. The plugin's description names hosted MCP among its features, and the connector ships alongside the plugin's three skills and four slash commands.